**Our usage dashboard reports more output tokens for streamed Claude calls than seems plausible. The handler does `total +=` on each `message_delta`. Could that be it?**

It very likely is. In a Claude Messages API stream, the token counts under `usage` in a `message_delta` event are cumulative: each one is a running total, not an increment. A stream can contain more than one such event, so adding them together counts the same tokens repeatedly. Overwrite your stored value with each new figure.

These events exist to report top-level changes to the final `Message`, which is also where the stop reason appears:

```sse
event: message_delta
data: {"type": "message_delta", "delta": {"stop_reason": "end_turn", "stop_sequence":null}, "usage": {"output_tokens": 15}}
```

In this example, 15 is the output count so far for the whole message.